**`CLAUDE_STREAM_IDLE_TIMEOUT_MS`**

`CLAUDE_STREAM_IDLE_TIMEOUT_MS` is the idle timeout for Claude Code's stream watchdog, which aborts an API request whose body stops streaming after the headers arrive. The default is `300000`, and that number is also the enforced minimum. TypeScript Agent SDK applications can raise the value through the `env` option of `query()`, but a smaller one is clamped to `300000`.

```typescript
import { query } from "@anthropic-ai/claude-agent-sdk";

const result = query({
  prompt: "Analyze this code",
  options: { env: { ...process.env, CLAUDE_STREAM_IDLE_TIMEOUT_MS: "600000" } },
});
```